# Minutes: approving a key for the security audit

**Topic:** an Enterprise Admin API key for this year's security audit of our Claude Enterprise organization.

**1. Scope proposed.** The security lead asked for `read:org_audit`, the scope (permission) that spans several APIs. It is read-only and meant for security audits.

**2. Who creates the key.** The organization owner offered to. That isn't possible: only the primary owner can create a key with this scope. The primary owner took the action.

**3. Coverage read aloud.** The key will be able to call:

- every read endpoint of Admin API user management
- every read endpoint of the Compliance API
- every Plugins API `GET` endpoint
- every Connectors API `GET` endpoint (in beta)
- the IP allowlist read endpoint (in beta)

The finance attendee asked whether spend limits or usage reports would come along. They won't. The Spend Limits API, the analytics APIs, and every other API missing from the list are outside the scope.

**4. Member content.** One attendee assumed that read-only meant settings and member lists. The security lead corrected this. Our organization has the Compliance API enabled, and where it is enabled the scope reads members' chats, files, projects, artifacts, and session transcripts.

**5. Other organizations.** Our parent organization also holds a second linked organization. A new key with `read:org_audit` reaches only the organization it is created in, so this key won't read the second one.

**Decision:** approved, for our organization.